**What requirements does RAINN set before it adds a new way for survivors to get in touch?**

William Bondurant, CTO of RAINN (the Rape, Abuse & Incest National Network), told Anthropic that every channel the organization builds has to be anonymous, confidential and encrypted. His reasoning is that survivors can have a real fear of repercussions for reaching out, so they need to be able to trust the channel completely. He added that the trust has to cover the platform itself and cannot rest only on RAINN's promise to the survivor. In his view, platforms like Signal, WhatsApp and Telegram work because no one, whether employees or bad actors, can see the messages.